**App spend cap and organization Monthly spend limit**

The spend cap in Linked billing, a Claude Platform beta, sets how many US dollars one app can bill a customer's Claude organization each month. Claude's approval page presents it as a monthly spend limit, a label that resembles a separate setting. That other setting, the organization's **Monthly spend limit**, is configured under Spend limits and restricts all of the organization's usage, not one app's share. The two are set separately, and an app's cap can be higher than the organization's limit.